**Briefing: the New Relic plugin for Claude Code**

*What it is.* New Relic is the name of a plugin in the Claude plugin marketplace, where its entry appears at claude.com/marketplace/plugins/newrelic. The listing sums it up in one phrase: "New Relic observability intelligence for Claude Code."

*Where it runs and what it draws on.* The listing names the terminal as the place where the work happens and New Relic telemetry data as the material that the plugin uses. In the listing's words, everything is done "all from your terminal using New Relic telemetry data."

*What the listing says a user can do.* Five activities are named, in this order:

1. Investigate APM performance. APM stands for application performance monitoring.
2. Analyze cloud costs.
3. Debug Kubernetes.
4. Write NRQL queries. NRQL is the New Relic Query Language.
5. Respond to alerts.

*How to read these claims.* The five activities are the listing's own account of the plugin. The short description gives each one as a brief phrase and applies the same two qualifiers to the whole set: the user stays in the terminal, and the data is New Relic telemetry. Cloud cost analysis and alert response are therefore described on the same footing as performance investigation, Kubernetes debugging and query writing.

*Other details on the entry.* The marketplace page also carries a link to the plugin's source, labelled "View source", and an install count, which stood at 522 when the page was recorded.